**Keep the evidence or cut the connection?**

A game studio uses self-hosted Claude Managed Agents to generate level scripts. A session has ended, but its sandbox looks compromised, and the team wants both the finished scripts and a record of what went wrong.

They have to choose before they stop anything. When a session has ended, stopping its sandbox can delete the session's files. On Kubernetes, `/workspace` can disappear along with a pod that shows `Terminating`. The decision to copy the session's files therefore comes first.

Copying has a cost: the sandbox's code keeps running for as long as the copy takes, and compromised code has the sandbox's network access. The studio weighs the files against that exposure.

One more loss belongs in the decision. Stopping a sandbox by hand discards any memory edits that the worker hasn't uploaded yet.